Sixty seconds, or 210 for Python, is the shutdown allowance to configure for a self-hosted worker in Claude Managed Agents (beta). Send SIGTERM first and hold off any hard kill, since finishing off a running tool call and uploading changed memory store files both take time. Left at its default, Docker follows the stop signal with SIGKILL after 10 seconds. Under an orchestrator, enter the number as the termination grace period. With `docker run`, pass it as `--stop-timeout 60` or `--stop-timeout 210`.